**Sample strings for `view` output**

*I'd like my Claude memory tool handler to mirror the documented example. Tabs or spaces? How deep? Are hidden files shown?*

The example uses tabs. For `view /memories`, the listing reaches up to 2 levels deep, omits hidden items and `node_modules`, and puts a size, a tab, and a path on each line:

```json
"Here're the files and directories up to 2 levels deep in /memories, excluding hidden items and node_modules:\n4.0K\t/memories\n1.5K\t/memories/customer_service_guidelines.xml\n2.0K\t/memories/refund_policies.xml"
```

For a file, the text opens with "Here's the content of", the path, and "with line numbers:". Each following line has its number and a tab before the text:

```json
"Here's the content of /memories/customer_service_guidelines.xml with line numbers:\n     1\t<guidelines>\n     2\t<addressing_customers>\n     3\t- Always address customers by their first name\n     4\t- Use empathetic language\n..."
```

Either string goes in the `content` field of the `tool_result` block.